Tool-input buffering is the Claude API's default behavior on a stream: each parameter of a tool call is held and validated before any `input_json_delta` event (the event that delivers a fragment of tool input) is emitted for it. With something as short as `{"location": "Paris"}`, the wait is invisible. For a code block, a document or a file body, the client gets nothing until the entire parameter has been generated. A parameter of 20K tokens produces a silent gap lasting multiple minutes.